**Decision guide: where does a task belong?**

The use cases in Anthropic's Claude Science product guide fall into three research stages covered by Claude Science ("Discover and plan", "Analyze", "Polish and publish") and one adjacent category of document and regulatory work covered by Cowork and Microsoft 365. These questions help place a task.

**Is something still being designed or scoped?** Look under "Discover and plan" in Claude Science. That stage includes designing experiments, protocols and constructs, working out an assembly strategy for ordering, generating hypotheses against pathway and ontology references, and scanning competitive trials with a cross-reference to preclinical model availability.

**Does the task concern protein or compound data?** Look under "Analyze" in Claude Science. It lists proteomics quantitation and interpretation, protein structure prediction and homolog search. For cheminformatics it lists similarity search, structural alert flagging and prediction of ADMET (absorption, distribution, metabolism, excretion and toxicity).

**Is the output a document or regulatory deliverable?** Look to Cowork and Microsoft 365, where qualified human review is the condition before anything enters a regulated record. The guide lists clinical study report (CSR) section drafting from tables, listings and figures (TLFs); Common Technical Document (CTD) module authoring and gap analysis against current guidance; serious adverse event (SAE) narrative drafting and quality control; medical information response drafting; standard operating procedure (SOP) drafting; deviation write-ups; and inspection-readiness summaries.

**Does the task involve a protocol?** Protocols appear in two places. Experiment and protocol design is a Claude Science use case, whereas protocol and synopsis drafting against the sponsor shell is listed for Cowork and Microsoft 365.